A user drops an image of a metal part into a web app and expects a 3D model in the industry-standard STEP format. The developer knows fairly exactly what should happen once that image arrives, and the whole process can easily be coded as steps defined in advance. Those two qualities make the feature an ideal case for a workflow, the Claude API strategy of calling Claude through a predetermined series of steps.